The claude.ai sign-in screen and the configuration error are two different signals in Claude Desktop on third-party (3P). On a device that has a profile or a local configuration, the standard claude.ai sign-in screen appearing in place of the home screen means that the app did not read the configuration. A configuration error means something else: the app read the configuration but can't use it.